**Q: I operate self-hosted Claude Code runners on Amazon Bedrock. Is there any way to control which model version developers get when they choose `opus`?**

Yes. The per-family pinning variables, the ones described under "Pin model versions" for Amazon Bedrock and for Google Cloud's Agent Platform, do pass from the runner's environment into sessions. Set them where you set the runner's other variables.

Their reach is limited to aliases: they determine what a short name such as `opus` maps to. A session that specifies a full model ID is unaffected by them. They are also different from `ANTHROPIC_MODEL` and `ANTHROPIC_DEFAULT_MODEL`, which the runner removes before starting a session. Self-hosted environments, where a runner you deploy executes cloud sessions on your infrastructure, are in public beta on Team and Enterprise plans.